Four components divide the Infor M3 work in one Claude marketplace plugin. Buying work goes to m3-buyer, rush or expedited orders to m3-customer-service-rep, and production planning to m3-production-planner, while single questions and actions from any role are handled by m3-foundation. Together these four are what the listing shows as included in Infor Industry AI for Claude.